The onboarding wiki for a school-timetabling startup has a single bookmark labelled "Sonnet 5.5 system doc". One new hire clicked it hoping for safety results and found instructions addressed to the model. Hana, who owns the wiki, had assumed only one such document existed.

Claude Sonnet 5.5 has two, with similar names and different contents:

- The system prompt page shows the prompt that Claude Sonnet 5.5 uses on claude.ai and the Claude apps: https://platform.claude.com/docs/en/release-notes/system-prompts/claude-sonnet-5-5
- The system card covers safety evaluations and deployment decisions for Claude Sonnet 5.5: https://www.anthropic.com/document/claude-sonnet-5-5-system-card

The domains help tell them apart, since the prompt sits on platform.claude.com and the card on anthropic.com. Hana splits the bookmark into two entries, one per document, and sends the new hire to the card.